**`speed` next to the model `id`**

`speed` is the key in a Claude Managed Agents agent's `model` object that carries fast mode. It uses the same object form as `effort`, the key for the effort level, so `model` is written as an object instead of a bare ID string. The setting applies only to a model that has fast mode. This `model` value turns fast mode on for `claude-opus-5-5`:

```json
{"id": "claude-opus-5-5", "speed": "fast"}
```